Section 10 of the GNU General Public License v3.0 is headed "Automatic Licensing of Downstream Recipients." Each time a work covered by the License is conveyed, the recipient automatically gets a license from the original licensors to run, modify and propagate that work, subject to the License. The party who conveys the work carries no responsibility for enforcing compliance by third parties. The anthropics/skills repository includes the text in THIRD_PARTY_NOTICES.md, where FFmpeg 7.0.2 is the component listed under this license.